**What should go in our message to Anthropic after archiving a research preview MCP tunnel that leaked?**

*Its page never had a banner, just a Tunnel token that we could reveal. We want a replacement tunnel soon.*

Include a request for access to MCP tunnels. You need that access to set up a new tunnel, and a page that shows a **Tunnel token** in place of a banner or **Beta token** is what an organization without the access sees.

Contacting your Anthropic account team is already the last step of the "This is a beta tunnel" leak response in claude.ai, after an Owner revokes the Tunnels API keys, removes the connectors, and permanently archives the tunnel. When the page showed no banner, make the access request in that same contact.